# Decision guide: which BAA applies to each Claude Desktop on 3P provider

Claude Desktop on third-party (3P) sends model inference to a provider that the organization picks. For work involving protected health information (PHI), that choice decides which business associate agreement (BAA) is relevant, and whether Anthropic's BAA covers the deployment at all.

| Provider | BAA position |
|---|---|
| Amazon Bedrock | BAA with the cloud service provider |
| Google Cloud's Agent Platform | BAA with the cloud service provider |
| Microsoft Foundry (Hosted on Anthropic or Hosted on Azure) | BAA with Anthropic |
| Claude Platform on AWS | Not covered by Anthropic's BAA |
| Claude Models on Google Cloud (Anthropic managed) | Not covered by Anthropic's BAA |

**Amazon Bedrock or Google Cloud's Agent Platform.** The app sends no user data, prompts, or completions to Anthropic, so uploaded PHI isn't something Anthropic interacts with. The exception is a Claude model on Google Cloud's Agent Platform for which the organization turns on data sharing, since that gives Anthropic access to the model's prompts and responses. Besides having the BAA in place, review any MCP servers for HIPAA compliance before connecting them.

**Microsoft Foundry.** Anthropic's API reached this way is a HIPAA Eligible Service under either hosting option, provided the HIPAA configuration is enabled. Claude Code and Cowork through Microsoft Foundry are not Eligible Services even then, so PHI stays out of those sessions.

**Claude Platform on AWS or Claude Models on Google Cloud (Anthropic managed).** Claude Desktop on these two providers falls outside Anthropic's BAA, even with HIPAA readiness enabled. Sessions that use them must not contain PHI.